**Q: New to MCP. How many statuses can a spec feature have, and what does "Active" mean for me?**

There are three. SEP-2596 (created 2026-04-17) places every Model Context Protocol specification feature in exactly one state at a time: Active, Deprecated or Removed. A feature never holds two states at once.

Active is the normal case. It means that the feature belongs to the Current revision of the specification and that no removal is planned. As an implementer, you build it according to the feature's normative requirements.

Deprecated features are still in the specification but scheduled for removal, and Removed features have been deleted from `draft`. Because SEP-2596 is a Final proposal kept as a historical record, consult the current MCP specification and its changelog for authoritative requirements.